A draft trial forecast narrative may label a stage's grounding bullets *Data*, *Modeling choice*, *Alternatives considered* and *What it does to the forecast*. Editing turns these, respectively, into **Anchored on**, **Model choice**, **Why not** and **Swing**, which are the only four labels allowed. That sequence is also the required order, and each label appears a single time per stage, so repeated bullets under one label are combined. Claude is given this scheme for stage-by-stage narratives by `copyedit_section.md`, the copy-editing prompt of Anthropic's Clinical Trial Forecast skill.